`KEEP_TURNS = 2` in Anthropic's Python example of keep-tail compaction (Claude API, beta) means that the last two turns are kept word for word. The example counts one `user` message and the assistant reply to it as a single turn, so two turns equal four messages:

```python
KEEP_TURNS = 2
split = -2 * KEEP_TURNS
older, recent = history[:split], history[split:]
```

The history is cut four messages from the end, and `recent` therefore begins with a `user` message.